# Briefing: settings, hooks and plugins for Claude Code administrators (2.1.49 to 2.1.63)

This briefing covers the changes to Anthropic's Claude Code in versions 2.1.49 through 2.1.63 that affect people who configure the tool for others.

**Delivering managed settings.** Version 2.1.51 allowed managed settings to be set through a macOS plist or the Windows Registry. The changelog points to https://code.claude.com/docs/en/settings#settings-files for details.

**Watching configuration changes.** A hook event is a point in a session at which a configured hook runs. Version 2.1.49 added the `ConfigChange` event, which fires when configuration files change during a session. According to the changelog, it enables enterprise security auditing and optional blocking of settings changes.

**Hooks over HTTP.** Version 2.1.63 added HTTP hooks. Instead of running a shell command, such a hook can POST JSON to a URL and receive JSON.

**Plugin distribution.** Three changes apply to plugins.

- Plugins gained the ability to ship a `settings.json` for default configuration in 2.1.49.
- The plugin marketplace's default git timeout rose from 30s to 120s in 2.1.51, and `CLAUDE_CODE_PLUGIN_GIT_TIMEOUT_MS` was added to configure it.
- Installing plugins from npm sources gained support for custom npm registries and for pinning a specific version, also in 2.1.51.

**Language server startup.** Version 2.1.50 added support for a `startupTimeout` configuration for LSP (Language Server Protocol) servers.